When AWS, acting as a partner, runs the Claude service, when only a subset of features is offered, when release schedules vary, and when model IDs carry an `anthropic.` prefix, the service in question is Amazon Bedrock. Those traits should not be assumed for Claude Platform on AWS, a separate offering that Anthropic operates on AWS infrastructure with an API surface matching the first-party one, some per-feature exceptions aside.